# Inference providers and model settings in Claude Desktop, December 2026

Administrators control Claude Desktop through managed configuration. Each setting has an MDM key name, used for plist or registry deployment, and an equivalent JSON shape, used in a local file or in bootstrap remote configuration.

Release v19.9903.0 (2026-12-10) gave the `inferenceProvider` key two more values. The value `anthropicAws` selects Claude Platform on AWS, and `anthropicGoogleCloud` selects Claude Models on Google Cloud (Anthropic managed). Release v19.9903.1 followed on the same day with no configuration changes.

Five string keys arrived with the new providers:

| MDM key | Holds |
| - | - |
| `inferenceAnthropicAwsRegion` | Workspace region |
| `inferenceAnthropicAwsWorkspaceId` | Workspace ID |
| `inferenceAnthropicAwsApiKey` | AWS API key |
| `inferenceAnthropicGoogleCloudProjectId` | Google Cloud project ID |
| `inferenceAnthropicGoogleCloudWorkspaceId` | Claude workspace ID |

The JSON form gathers these under `inference`:

```json
{
  "inference": {
    "region": "<string>",
    "workspace": "<string>",
    "credential": {
      "apiKey": "<string>"
    },
    "projectId": "<string>"
  }
}
```

Token accounting changed in v19.9903.0 too. From that release, `inferenceMaxTokensPerWindow` counted all output of every model call made while Claude works, and calls made by subagents were part of the count.

The model list also affects skill scanning, which `skillScanningEnabled` governs. Release v18.35363.2 (2026-12-04) let the scan accept just under 1 MB of text, whether in a single file or spread over several, when `inferenceModels` contains Claude Opus 5.5 or Claude Sonnet 5.5. An entry that sets `supports1m` to `false` does not qualify, and a model that is listed under a different name qualifies only with `behavesAs`.